Output is usually where the time goes in a Claude API workload, according to the Claude Cookbook on latency optimization, which tested mainly 5.5 models on the Messages API. The advice is to ask for less of it, since a shorter answer often means shorter thinking too. For a task that needs deep reasoning but only a brief answer, use structured outputs to keep the response short and set effort separately.